Tool activity is one of three things that a session transcript from Anthropic's Compliance API carries, next to user prompts and assistant responses. It should not be confused with tool definitions, which are omitted from both local transcripts (sessions on users' machines) and remote transcripts (sessions in the cloud). MCP server configuration is omitted from both kinds as well. Thinking blocks are never part of a transcript.